Each Tuesday, Kwame has Claude check several competitors' websites for his bicycle shop. This week's summary covers all but one. When he opens the missing site himself, it asks him to prove he is human.

That challenge is a CAPTCHA, and it affects scheduled tasks in Claude Cowork, the feature that repeats described work on a schedule. If a site shows a CAPTCHA, a scheduled task may do one of two things: wait for the person's answer, or finish without that site. A late result and an incomplete result can therefore have the same cause.

Kwame selects **Scheduled** in the left sidebar or under **Explore** and reviews the past run. Each scheduled task runs as its own session, so he can see whether it is waiting for his answer or completed without the site. If it left the site out, he checks that competitor himself.